Zoom AI Companion, the AI assistant built into Zoom's work platform, produced more accurate meeting summaries once Anthropic's Claude joined Zoom's federated approach, the company's practice of using several third-party models. The improvement in summary accuracy was 14%. That figure comes from Zoom's own internal testing and is reported in Anthropic's case study on Zoom.